`CLAUDE_CODE_PLUGIN_CACHE_DIR` redirects Claude Code marketplace and plugin installs away from `~/.claude/plugins`. Setting it at build time creates a seed, a pre-populated plugins directory:

```bash
CLAUDE_CODE_PLUGIN_CACHE_DIR=/opt/claude-seed claude plugin marketplace add your-org/your-marketplace
CLAUDE_CODE_PLUGIN_CACHE_DIR=/opt/claude-seed claude plugin install code-formatter@your-marketplace
```

The result mirrors the layout of `~/.claude/plugins`: `known_marketplaces.json`, `marketplaces/<name>/`, and `cache/<marketplace>/<plugin>/<version>/`. The seed may be mounted later at a path other than the one used to build it.